**Five candidate files compared: the toml 0.10.2 stress test**

In the first dogfood run (a trial of the kit on a real codebase) of Anthropic's code-migration-kit-with-claude-code, the Python library toml 0.10.2 was migrated to TypeScript. The note `examples/run1-toml/selection.md` names five files that were weighed for the stress test of the migration rules, and it titles the selection "criteria, not taste".

| File | Length given | Outcome | Reason recorded |
|---|---|---|---|
| `encoder.py` | 304 lines | Chosen | Scored on four listed criteria |
| `decoder.py` | 1057 lines | Rejected | Too large for a diff the inspector can hold |
| `tz.py`, `ordered.py`, `__init__.py` | Not given | Rejected | Too trivial to indict any rule |

The rejections set two bounds. A stress-test file had to produce a diff of a size the inspector could hold, and it had to contain enough substance to show a rule at fault.

Two of the four criteria that favored `encoder.py` concerned particular structures in its code. First, it contained two dead branches, that is, branches that never execute: a Python 2 guard at line 87 and an unreachable list branch at line 260. These tested the run's posture of porting dead code 1:1, written in the note as "port-dead-code-1:1". Second, it held a dispatch table named `dump_funcs` on lines 135-141. That table tested two mappings, the dict-to-object mapping and the function-map mapping.